**Content with the reply, impatient for it**

A support tool built on the Claude API displays nothing but Claude's final answers. The answers are good enough and the bill is acceptable, so the team can leave thinking, Claude's reasoning ahead of a reply, at its default. Under that default Claude thinks when the request calls for it, and the thinking text stays out of the response. Should the team want those same responses written sooner, Claude Platform offers a different feature for the purpose, called fast mode.